**A repeat sign-in that interrupts running jobs**

On versions earlier than v2.1.318, signing in again to a claude.ai account and organization already in use made Claude Code delete the stored login first and save the replacement afterward. Updating Claude Code in the place where the sign-in happens is the remedy. The symptom to look for is `claude -p` jobs exiting with the `Not logged in` error when someone repeats the sign-in.